**My company is deploying its own MCP servers. Can the MCP Infrastructure Working Group help us host or run them?**

No. Despite the name, the Model Context Protocol (MCP) Infrastructure Working Group doesn't provide infrastructure for people who use the protocol. Infrastructure for individuals, companies or third-party MCP deployments is out of its scope, and your company's servers fall in that category. The group works on the MCP project's own shared infrastructure and automation. It's also the wrong place for questions of protocol or SDK design, release decisions, website content or other groups' roadmaps, all of which its charter excludes.